**Procurement brief: which existing vendors can receive Claude traces**

To: Purchasing
From: Engineering

Engineering wants to turn on OpenTelemetry tracing for our Claude API workloads. Tracing records each Messages API request, tool use and Claude Managed Agents session as a trace made of spans, and sends it over the OpenTelemetry Protocol (OTLP) to an observability platform. Before any new purchase, please check the contract register for the eight names below. Each is a partner platform that Anthropic names for Claude traces.

| Vendor | How it is described |
| --- | --- |
| Snowflake | Agentic control plane with built-in observability and governance |
| Databricks | Unified AI control plane for observability and evaluation |
| Datadog | AI-powered observability and security |
| Dynatrace | Observability built for the age of AI |
| Amazon CloudWatch Omni | For building, observing, evaluating and optimizing agents |
| Braintrust | Active observability platform for agents |
| Pydantic Logfire | Production-grade AI and general observability |
| PostHog | All-in-one platform for building successful products |

Different teams care about different rows. The data team asked about the two control planes, Snowflake and Databricks. Operations asked about Datadog and Dynatrace. The agent developers picked Amazon CloudWatch Omni and Braintrust because both descriptions center on agents. Our backend lead suggested Pydantic Logfire since it covers AI and general observability together, and the product manager suggested PostHog.

One question applies to every vendor. Traces default to the Metadata only content mode, which leaves out model prompts and responses. If we later choose Full content, prompts and responses are included, and the vendor stores them under its own access and retention settings. Please pull those terms from each contract so we can check them against our requirements.